A plant being set up on new software almost always has the answers to half the setup questions sitting in documents nobody thought to hand over. That is the premise the Claude for Manufacturing plugin (anthropics/claude-plugins-official) works from. Its `onboarding` skill therefore requests those files early and reads them, so that the later interview asks the user to "confirm or correct" what was found. The stage that collects and reads the files is Step 2, called bulk document intake.